**/standup and /incident-response in Claude Cowork**

`/standup` and `/incident-response` are skills that ship with the Engineering plugin for Claude Cowork. The `/standup` skill generates a standup update from recent activity. The `/incident-response` skill runs an incident response workflow that triages the incident, communicates about it and writes a postmortem. Both come with the plugin, which may not be available yet if an admin manages plugins.